The order of precedence for access to claude.ai's Security posture page has three levels. **Owner**, **Primary owner**, or a custom role with **Owner access** is first. **Can manage** is second and **Can view** is third, both being settings in a custom role's **Security posture** row. When several levels fit one member, the earliest applies. An Owner therefore keeps the ability to turn the page off and on, and **Can manage** outranks **Can view**.